A volunteer dispatcher named Tom wants Claude to read out weather warnings, but his first C# attempt hands over the raw government JSON, and he would rather send short labeled lines.

The `GetAlerts` tool in the C# weather server from the MCP (Model Context Protocol) server tutorial shows a compact layout. For every item in `alerts` (the response's `features` array), it opens the `properties` object and writes five labeled lines:

```csharp
return string.Join("\n--\n", alerts.Select(alert =>
{
    JsonElement properties = alert.GetProperty("properties");
    return $"""
            Event: {properties.GetProperty("event").GetString()}
            Area: {properties.GetProperty("areaDesc").GetString()}
            Severity: {properties.GetProperty("severity").GetString()}
            Description: {properties.GetProperty("description").GetString()}
            Instruction: {properties.GetProperty("instruction").GetString()}
            """;
}));
```

Note that the Area line comes from `areaDesc`, while Event, Severity, Description and Instruction come from fields with matching lowercase names. All alerts end up in a single string, with `"\n--\n"` between them. Tom adopts the same five labels for his dispatch tool.